To let Claude use a function from your own application, describe it with a name, a description and an input schema. Claude then requests the call, and your code executes it and sends the result back. Claude Platform refers to these as custom tools. When Claude calls more than one tool within a single response, the behavior is named parallel tool use.